**`model_context_window_exceeded`: the limit reports itself**

`model_context_window_exceeded` is the Claude Messages API `stop_reason` for a response that filled the model's context window. Its presence means that Claude produced the maximum number of tokens possible given the size of that input. An application seeking the longest output can therefore send the request without calculating input size beforehand and check the stop reason afterward. The response should be treated as truncated. Requests that enable Resumable Messages (beta) follow that feature's own steps for this stop reason.